About one hour is how long a Zoom access token lasts before it expires, so an integration needs a plan for refreshing and for the case where a refresh does not succeed. Re-authorization is the recommended fallback when refresh fails. Both points come from the token lifecycle step of the OAuth runbook shipped with the partner-built Zoom plugin for Claude.